Tomás consults for two logistics clients who reach Claude through different cloud platforms, one through Amazon Bedrock and the other through Microsoft Foundry. After hearing that much larger requests are now allowed, he asks whether both clients can start sending bigger stacks of shipping documents in one call.

Neither client gets the increase. The 128 MB request limit for the Messages API and the Token Counting API applies to the native Claude API, where Anthropic raised it from 32 MB. Other platforms keep their original limits, which range from 20 MB on Amazon Bedrock to 32 MB on Microsoft Foundry. Tomás therefore has to size requests by platform: up to 20 MB for the Bedrock client and up to 32 MB for the Foundry client. A 25 MB request fits on Foundry but exceeds the Bedrock limit, and a 60 MB request fits on neither, though the native Claude API allows it.